**A request that lost its model and messages**

The developer of a trivia game wants one undocumented field added to a Claude request. Using the Anthropic TypeScript SDK, he puts it in the options object at the end of `client.messages.create()`, under `body`. The outgoing request now holds only that field; the model name and the conversation are gone.

The `body` request option substitutes for the entire body and merges nothing, so `model` and `messages` are dropped. The `query` option works the same way: it takes the place of whatever query parameters the method would send, and any that are still needed must be listed in it again.

For this call, the field can sit among the normal parameters, with a comment that silences the type error:

```typescript
await client.messages.create({
  max_tokens: 1024,
  messages: [{ role: "user", content: "Write a geography question" }],
  model: "claude-opus-5-6",
  // @ts-expect-error baz is not yet public
  baz: "undocumented option"
});
```